# Troubleshooting: errors in Claude Tag's Connect an AWS role dialog

An AWS role connection lets Claude Tag sign in to an IAM role in your AWS account with a short-lived identity token. You create one in the **Cloud roles** section of the **Federated agent access** page, under **Claude Tag** in the admin settings sidebar, as an organization Owner or an admin with full Claude Tag management permission. Two messages come up while connecting.

## "Enter a role ARN like `arn:aws:iam::123456789012:role/ClaudeTag`"

**Meaning:** The **Role ARN** field rejected what you entered.

**Most common cause:** The ARN is in the AWS GovCloud (US) or AWS China partition. Roles in those two partitions can't be connected.

**What to do:** Check which partition the role's account is in. The role has to live in an AWS account in the standard AWS partition, and its ARN has the shape the message shows. If the role is in GovCloud (US) or China, retyping the ARN won't help.

## "This role is already connected in the bundle"

**Meaning:** The role already has its one connection. Each role connection is created inside an access bundle, and it applies wherever that bundle applies. A role can be connected in one bundle only, so a second attempt is refused.

**What to do:** Stop trying to connect the role again. Find its row in the **Cloud roles** table, where the role's ARN appears under **Role** and the bundle that holds it appears under **Access bundle**. Apply that existing bundle in the places where you need the role. Claude then uses the role in the channels where the bundle applies, within the limits for channels with guests and Slack Connect channels.